**Decision guide: which setting shapes SSH connections in Claude Desktop on 3P?**

Claude Desktop on third-party (3P), version 1.40609.0 or later, can run the Claude Code engine of a Code session on a host that the user reaches over SSH. These are called SSH remote sessions. The setting that turns them on is `sshHostAllowlist`, which names the hosts that users can connect to. List only hosts that you trust, because enabling the feature sends your inference credential to them, unless the credential is one that stays on the device.

Once hosts are allowed, match each further goal to its control.

| Your goal | What to use |
| - | - |
| Choose the SSH client that devices use | `sshTransport` and `sshClientPath` |
| Pre-configure connections | `sshConfigs` |
| Turn off local Code sessions | `disableDesktopLocalSessions` |
| Limit file downloads | `remoteFileDownloads` |
| Let connections use a jump host | Allow jump hosts |

**Client choice.** Claude Desktop connects through either the device's OpenSSH client or its own built-in SSH client. It also applies the host's entry from the device's `~/.ssh/config`.

**Connections.** A user can add a host in the environment picker in Code by entering its address, port, and an identity file. Reach for `sshConfigs` when you would rather set connections up in advance.

**Local sessions and downloads.** These are two different controls. If the request is to stop local Code sessions, the answer is `disableDesktopLocalSessions`. If the request is to restrict file downloads in SSH remote sessions, the answer is `remoteFileDownloads`.